**What do the status labels mean for Claude's thinking budgets?**

*Our architecture review needs a one-line status per model for the setting where you give Claude a token allowance to reason with. How many statuses are there?*

There are two. That setting is extended thinking, enabled on the Messages API with `thinking.type: "enabled"` and `budget_tokens`. Models that support it are labeled as follows:

- **Available:** Claude Mythos Preview, Claude Opus 4.5, Claude Haiku 4.5
- **Deprecated:** Claude Opus 4.6, Claude Sonnet 4.6

Add a platform column to your review, since not every platform carries all five models for this feature. Note as well that extended thinking overall is a legacy, deprecated feature whose recommended alternative is adaptive thinking. Claude 4.7 and later models reject it with a 400 error.